An analyst tracking young advertising-technology companies wants to know how fast one built on an AI model expected to grow. Anthropic's case study on Advolve, which uses Claude as the central orchestrator of its digital marketing platform, gives two forward-looking figures, both for 2025. Advolve projected 10x revenue for that year. It also anticipated that the ad budgets under its management would exceed $100M by the end of 2025. The case study attributed Advolve's business growth to Claude's impact and tied the expected scaling to the company's AI-native approach. The analyst should record both numbers as the company's projections at the time of the case study, not as confirmed outcomes.